Adding to a store catalog through the GoDaddy plugin for Claude is covered by four listed tools. Product media is named in `add_store_product_media`, and attribute values for variants in `add_store_variant_attribute_values`. Products and collections appear together in two tool names, `add_store_collection_products` and `add_store_product_to_collections`. All four are in the tool list on the plugin's Claude marketplace page.